**Q: npm package name for the official Claude SDK in TypeScript?**

It's `@anthropic-ai/sdk`. That is the npm name of the Anthropic SDK for TypeScript, the library that gives server-side TypeScript or JavaScript applications access to the Claude API. Install it from your project directory:

```sh
npm install @anthropic-ai/sdk
```

Type the full scoped name, including the `@anthropic-ai/` prefix. The same string is what you import from once the install finishes:

```js
import Anthropic from '@anthropic-ai/sdk';
```

On Node.js, the package needs version 20 LTS or later, and only releases that haven't reached end of life are supported.